A developer with an individual Claude Console account has no ability to create an Admin API key until an organization exists. The required first step is setting one up at `platform.claude.com/settings/organization`, the Console's Organization settings page. Being on the claude.ai Team plan doesn't provide access either, since the Claude Admin API is unavailable to organizations on that plan. These conditions apply to the Rate Limits API because its endpoints are part of the Admin API.